After a large bulk run writing quiz questions for textbook chapters, an education startup finds a few chapters with no questions. Its code logged successes and errors, and these chapters appear in neither list.

The Message Batches API, Claude's asynchronous route for Messages API requests, has four result types: `"succeeded"`, `"errored"`, `"canceled"` and `"expired"`. Code that handles only the first two misses the others. A request whose result type is `"expired"` needs to be resubmitted. In the Python SDK, collect those labels and send the matching requests again, where `original_requests` maps each `custom_id` to its `Request`:

```python
expired = [
    result.custom_id
    for result in client.messages.batches.results(message_batch.id)
    if result.result.type == "expired"
]
if expired:
    retry_batch = client.messages.batches.create(
        requests=[original_requests[cid] for cid in expired]
    )
```

The startup then polls the new batch and reads its results as usual.